**`max_jwt_lifetime_seconds`**

`max_jwt_lifetime_seconds` is a Number attribute on each issuer listed by the `anthropic_federation_issuers` data source in the Anthropic Terraform provider. It gives the maximum allowed spread from the `iat` claim to the `exp` claim for assertions from that issuer. The range is 1 to 176400 seconds, which is up to 49 hours. Assertions must carry both `iat` and `exp`, and a missing `iat` is rejected.